Kwame wrote a firewall rule meant to let only his Claude Code self-hosted runners talk to a proxy VM. He tested it from a neighbouring server, saw curl complain about a certificate, and took the error as proof that the port was closed.

With the self-hosted Agent Proxy (public beta), that reading is backwards: curl error `(60)`, a certificate error, means the connection got through. The listener is closed only when the attempt fails with curl error `(28)` or `(7)`.

The test runs on a machine inside the proxy's private network but outside the runners' address range, and connects by IP address:

```bash
curl --noproxy '*' -sS --connect-timeout 5 https://<proxy-ip>:8443
```

Kwame then repeats it against the VM's IPv6 address, written in brackets.